**Uniform treatment and enforced verification across many items**

When a job involves a long list of items, a user typically wants the last one handled exactly like the first and the checking step actually carried out. Claude Code provides this by taking the plan out of the model's context window and writing it as code, so the script dictates that verification runs. The same arrangement lets a single run direct dozens or even hundreds of agents, at a higher token cost. The feature is the dynamic workflow, available from CLI v2.1.154.